**A second install of the same MCP tunnel keeps its ID and domain**

Installing an existing Claude Enterprise MCP tunnel once more doesn't call for new identifiers: the ID (starting with `tnl_`) and the domain (like `abc123.tunnel.anthropic.com`) stay the same. On a first install or a later one, a mistake in the domain slips past the stack's setup component, so the check is manual. An Owner opens the tunnel's page in claude.ai and compares it with the deployment's values, found in `values.yaml` for Helm or as `TUNNEL_ID` and `TUNNEL_DOMAIN` in `.env` for Docker Compose.